After an hour with a company's quarterly call, a junior equity associate has pages of notes and no sense of which ones matter. Step 4 of the workflow in the earnings-analysis skill, which belongs to the earnings-reviewer plugin in Anthropic's financial-services repository, gives Claude a short list for this job. Claude is told to listen to or read the earnings call transcript and note five things.

The first is management's tone: confident, cautious or defensive. The second is the key topics emphasized, such as product launches, geographic trends and competition. Third come the questions from analysts, which show what investors are concerned about. Fourth is the guidance provided, and whether it was raised, lowered, maintained or introduced. Last are any surprises or unexpected commentary. The associate can sort the notes under the same five headings before the analysis phase begins.